**`issuer_url` on a federation issuer**

`issuer_url` is a required string on a Claude API federation issuer, the record of an external OIDC identity provider trusted for workload identity federation. It holds the `iss` claim value that Anthropic compares incoming JWTs against, and the match has to be exact. For example, an issuer created through `POST /v1/organizations/federation_issuers` with the value below matches only JWTs whose `iss` claim is that same string.

```json
"issuer_url": "https://token.actions.githubusercontent.com"
```